**Q: Any real customer results on Claude Opus 5.5 needing fewer turns?**

Anthropic cited Zeta Labs, which compared Claude Opus 5.5 with Claude Opus 5. Zeta Labs saw fewer turns and tool calls per task with Opus 5.5, at nearly half the cost, and twice as many of its hardest tasks were completed. Anthropic offered this as an example of Opus 5.5 being able to accomplish the same task in fewer turns than other models. It attached a caution: needing fewer turns won't hold for every task.